**New to the Claude C# SDK. The compiler says `ModelListParams` has no `Betas`, yet I've seen sample code that sets it. Who's right?**

Both, because two classes share that name. In the `Anthropic` package for API version `2026-10-21` (13.0.0 is the first), `ModelListParams` and `ModelRetrieveParams` in `Anthropic.Models.Models` have no `Betas` property. The classes of the same names in `Anthropic.Models.Beta.Models` are the ones that the methods on `client.Beta.Models` take. Change the `using` line and the call together:

```csharp
using Anthropic.Models.Beta.Models;

var page = await client.Beta.Models.List(new ModelListParams { Betas = [beta] });
```

Older code that sets `Betas` and calls `client.Models.List` needs the same two edits. The beta methods return `BetaModelInfo` instead of `ModelInfo`.